On a plant wholesaler's ordering site, the quantity field vanished just before a garden-center app tried to click it. Two more calls from Claude, `type` and `key`, were waiting in the same turn, and the developer needed to know what to send for them.

The browser use tool (`browser_toolset_20260801`) defines a halt rule for a batch action, meaning several member calls in one assistant turn. The application stops at the first failure. The failed call's result carries `is_error: true` and a text description of the problem. Every later call in the turn isn't run, yet still receives a result with `is_error: true` and an exact sentence:

```json
{
  "type": "tool_result",
  "tool_use_id": "toolu_01Ez4kLb1nQ2vXo8sJ9pWm3c",
  "toolset_name": "browser",
  "content": "Not executed: an earlier action in this turn failed.",
  "is_error": true
}
```

The `key` call gets the same text under its own `tool_use_id`.